An editor's assistant tool filed a style note under `/drafts/style.md`, and the note is now final. Lucía, who maintains the tool, had been moving such notes by copying the text to a new location and deleting the original, then fixing every record that pointed at the old identifier.

The beta Update a Memory endpoint on Amazon Bedrock removes that chore. A memory is a text document at a path inside a memory store, and the optional `path` body parameter (string or null) renames it to a new path. The memory keeps its `id`, so her records remain valid. She sends this body to `POST /anthropic/v1/memory_stores/{memory_store_id}/memories/{memory_id}`:

```json
{"path": "/final/style.md"}
```

Because `content` is absent, the text is untouched. The reverse also holds: an update that omits `path` keeps the memory at its current path.